The two identifiers in the sample reply to archiving a vault credential can be told apart by their prefixes. `vcrd_011CZkZEMt8gZan2iYPQfSkw` starts with `vcrd_` and is the credential's `id`. `vlt_011CZkZDLs7fYzm1hXNPeRjv` starts with `vlt_` and is the `vault_id`. The object labels itself with `"type": "vault_credential"`. These values come from the example response of Archive a Credential, a beta Claude API endpoint at `POST /v1/vaults/{vault_id}/credentials/{credential_id}/archive`.